**An internal runbook built on the general Access Transparency page**

*Our runbook copies the general Access Transparency page and the EFS guide's check. We now offer Enterprise Frontier Safeguards (EFS) to customers. Still accurate?*

It is accurate only where it agrees with the workspace-level rules. Access Transparency is a Compliance API record of access to your data by Anthropic personnel, for everything the feature covers. Companies offering EFS follow rules under which it turns on permanently, one workspace at a time, in the organization that carries customers' traffic. Wherever those rules differ from the general page or from the EFS guide's "Check Access Transparency" instructions, the workspace-level rules replace them. Update the runbook accordingly if you run on Claude Platform, Claude Platform on AWS, or Claude Models on Google Cloud (Anthropic managed).